To change which model gives planning advice in the Claude API's beta advisor tool, a developer edits the tool definition. To change which model does most of the generating, the developer edits the request itself. Both settings share a field name, so position decides the meaning. The generating model, called the executor, comes from the request's top-level `model`. The planning model, called the advisor, comes from the `model` nested in the tool entry, which here is `claude-opus-5-5`:

```json
{"type": "advisor_20260301", "name": "advisor", "model": "claude-opus-5-5"}
```